`query_records`, `count_records`, `get_record` and `aggregate_records` are the tools that the Zite plugin for Claude lists for reading and analyzing records. Going by their names, they query records, count records, get a record and aggregate records. All four appear in the plugin's Claude marketplace listing, which describes Zite as helping users inspect, query, analyze and update private workspace data through Claude.